A Managed Agents multiagent session (beta, on Claude Platform) fits two reading-heavy patterns well. The first is research across several sources in parallel. The second is working through large amounts of material without filling the context of the coordinator, the agent that delegates. Each delegated piece runs in its own thread with a fresh context window, threads run in parallel in the same container, and only the subagent's report returns to the coordinator.